**Raindrop in the Claude marketplace**

Raindrop is listed in the Claude marketplace at claude.com/marketplace/plugins/raindrop-ai under the tagline "Monitor your Agent". The listing has an "Add to Claude" link and offers an MCP server, which is a server that gives a coding assistant a set of named tools to call. According to Raindrop, this server puts a user's whole Raindrop org in their coding assistant.

Raindrop describes two ways to work with the server. The first is direct querying. From the coding assistant, a user can query five kinds of Raindrop data: events, signals, issues, conversations, and memory. The user carries out the investigation with the assistant.

The second way is delegation. The server can hand the investigation to Raindrop Triage, which Raindrop calls "our expert investigator for AI applications". Raindrop says this lets a user go from "something looks off" to a code fix without leaving the editor. That outcome is Raindrop's own claim about its product.

Among the tools named in the listing, three have "agent" in their names:

- `ask_agent_question`
- `get_agent_conversation`
- `get_agent_progress`

One of the three begins with the verb `ask` and takes a question as its object. The other two begin with `get` and name a conversation and progress. The marketplace listing gives these tools by name, alongside others whose names refer to evals, datasets, signals, dashboards, and memory.